Nothing stored in a message thread can be downloaded again: this beta Messages API feature, which holds a Claude conversation server-side for a short time, offers no read operation. If you send the `thread` field yourself without the SDK's thread helper, rebuilding a lost thread depends wholly on a transcript that your application saved. In Python, keep every turn in a list and resend it with the newest messages each time a continue request can't proceed. That list is `history`, typed `list[BetaMessageParam]` from `anthropic.types.beta`.

```python
history: list[BetaMessageParam] = []
# replay: messages=history + new_messages, thread={"type": "create"}
```